Six tools make up what Claude can call when working with ClinicalTrials.gov data through the connector listed as "Clinical Trials" on claude.com. The search tools are `search_trials`, `search_by_eligibility`, `search_by_sponsor` and `search_investigators`. Alongside them sit `get_trial_details` and `analyze_endpoints`. All six belong to the Clinical Trials Connector, which gives Claude access to the NIH/NLM registry of FDA-regulated clinical studies conducted worldwide.